A finance analyst at a 3,000-person manufacturer has packaged her month-end close skills into a Claude Cowork plugin, a bundle of skills meant for team use. Word has spread, and people in two other regions want it. Her current plan is to message each person separately and explain how to set it up.

Inside a larger company, the recommended way to share a Claude Cowork plugin is the organization's private marketplace. This is a catalog of company-approved plugins that an admin manages. Once the month-end plugin is published there, colleagues in every region find it in their Directory, labeled as coming from their company. Her practical step is to bring the plugin to whoever owns the marketplace, since that person does the publishing. Not every organization has set up a marketplace, so what she finds depends on what her admin has configured.